`organization_id` is restricted for most keys on Get Plugin Marketplace, the Claude API endpoint `GET /v1/organizations/plugin_marketplaces/{marketplace_id}` in the Plugins API for Claude Enterprise organizations. Only a `read:org_audit` or `read:compliance_org_data` key created for all of a parent organization's linked organizations can name a child organization. Any other key may put nothing but its own organization's ID in this query parameter, and a different organization returns a 404.